The **Routing** step of the Claude for Government tenant setup wizard has a form for adding a domain routing rule, which places people in an organization according to their email domain. The tenant administrator fills it in as follows:

1. In the **If** field, choose **Anyone with email domain**.
2. In the second field, pick the domain.
3. In the **Then place in** field, pick the organization.
4. Click **Add rule**.